The lead of a two-person team building a booking site has a recurring frustration: security problems turn up only after a release has gone out. He would like them caught while the code is still being written, and he would like help fixing them instead of just a list of complaints.

The marketplace listing for the Aikido Security plugin for Claude Code describes this timing. According to the listing, the plugin scans files in real time, using the Aikido MCP server as its scanning engine, and guides Claude to fix issues before they ship. The issues in question are SAST vulnerabilities (flaws found by static analysis of source code), exposed secrets and Infrastructure-as-Code misconfigurations. By the listing's account, the scan supplies the findings and Claude is guided toward the fixes before release.